**Q: Shortcut token volume: any published number?**

There is one. Shortcut, the AI-powered spreadsheet tool from Fundamental Research Labs, processed almost half a trillion tokens through its platform in January 2026. The figure appears in Anthropic's customer case study of Fundamental Research Labs, among the results the company achieved with Claude. It covers that single month, and it is given as "almost half a trillion tokens" rather than as an exact count. For a sense of the scale behind it, the same case study reports that Shortcut had more than 100,000 users at more than 1,000 companies.